**`resumption` and `server_timeout_minutes` in the Anthropic Java SDK**

`resumption` is a beta option that the Anthropic Java SDK (anthropic-sdk-java) began supporting in version 3.27.0, released 2026-12-22. With it enabled, a response that stopped at a limit can be continued. It has two requirements: the request sends the `resumption-2026-10-08` beta, and `resumption` is enabled. The same release added server timeouts through `server_timeout_minutes`, which sets how long the server works on a request.